## Enabling `file_upload`

`file_upload` is turned on in the Anthropic TypeScript SDK's beta browser toolset (`browser_toolset_20260801`) with three constructor options: `configs` enables the member, `confirm` supplies the approval function, and `filePolicy` supplies a `BetaNodeFilePolicy`. In the policy, `uploadDocumentIds` lists the Files API documents the model may attach. The driver class, `MyBrowser` below, must also implement `file_upload`.

```ts
import { BetaNodeFilePolicy } from '@anthropic-ai/sdk/helpers/beta/toolsets/node';

const browser = new MyBrowser(backend, {
  configs: { file_upload: { enabled: true } },
  confirm,
  filePolicy: new BetaNodeFilePolicy({
    uploadRoots: ['/task/uploads'],
    uploadDocumentIds: ['file_011CNha8iCJcU1wXNR6q4V8w'],
    downloadDir: '/task/downloads',
  }),
});
```